**Upload call and its result type, Anthropic Java SDK?**

*Which method sends a file to the Claude API, what should I assign the result to, and which package holds the classes?*

Call `client.files().upload(params)`. The argument is a `FileUploadParams` object that describes the file, and the return value is a `FileMetadata`. Both classes are in `com.anthropic.models.files`. The file content itself goes in through a `MultipartField`, which comes from `com.anthropic.core`.

```java
import com.anthropic.core.MultipartField;
import com.anthropic.models.files.FileMetadata;
import com.anthropic.models.files.FileUploadParams;
import java.io.InputStream;
import java.nio.file.Files;
import java.nio.file.Paths;

FileUploadParams params = FileUploadParams.builder()
    .file(
        MultipartField.<InputStream>builder()
            .value(Files.newInputStream(Paths.get("/path/to/file.pdf")))
            .contentType("application/pdf")
            .build()
    )
    .build();

FileMetadata fileMetadata = client.files().upload(params);
```

In this snippet, `client` is an already configured `AnthropicClient`.